**Get Bundle Domain and Delete Bundle Domain (Claude Tag API, beta)**

Get Bundle Domain and Delete Bundle Domain are two operations in Anthropic's beta Claude Tag API that share one path. A Bundle Domain is an entry that allows or blocks requests in the sessions that can use a Bundle. The `GET` call returns one Bundle Domain. The `DELETE` call removes it, and from then on the requests that it allowed or blocked are decided by whatever else covers them.

```
GET    /v1/organizations/claude_tag/bundles/{bundle_id}/domains/{domain_id}
DELETE /v1/organizations/claude_tag/bundles/{bundle_id}/domains/{domain_id}
```